`blocked` is a tool rule for managed MCP servers, the connectors that an administrator deploys in Claude Desktop on 3P. In Claude Desktop 20.24353.0 or later, setting it makes the app ask for a restart, but Claude can't use the tool even before that restart happens. A removed server is likewise unavailable to Claude before the restart, with two exceptions: the server replaces web search or Web Fetch, or it was the last server and another setting changed at the same time.